**The activity query in Common Room's account-research skill**

For a full account overview, the Common Room plugin's `account-research` skill fetches recent activity by calling `commonroom_list_objects` on Activity with `organizationId`, sorted by `activityTime` descending, with a limit of 15. Entries of type `EmploymentStarted` show contacts taking new roles. The skill adds a caution: when the person's previous role at the researched company has no `finishedAt`, the new role may be a side role rather than a departure, and Claude should say which the data shows.